A backend developer at a logistics company wants Claude Code to work through a long refactor, but she is tired of approving each step herself. She asks a colleague whether anything can make those yes-or-no decisions for her while still watching for danger.

Her colleague points to auto mode, which Anthropic introduced on March 24, 2026. Auto mode is a permissions mode in Claude Code, meaning a setting that determines how actions such as file writes and bash commands get approved. In this mode Claude makes the permission decisions on the user's behalf, and safeguards monitor actions before they run. At launch it worked with Claude Sonnet 4.6 and Opus 4.6. She can enable it by running `claude --enable-auto-mode` and cycling to it with Shift+Tab. Anthropic recommends using it in isolated environments, because it reduces risk without eliminating it.